**`hashicorp_vault`: `address`, `prefix` and a login**

`hashicorp_vault` is the `secret_store` type that connects a self-hosted Claude Managed Agents server to HashiCorp Vault. `address` locates Vault, `prefix` names the area reserved for the server's secrets, and exactly one login method completes the block. `approle` uses a `role_id` and a secret ID read from `secret_id_file`, `kubernetes` uses the server pod's service account token, and `token_file` uses a token that Vault Agent writes to a file.

```yaml
secret_store:
  type: hashicorp_vault
  address: https://vault.internal:8200
  prefix: cma-server/prod/
  approle:
    role_id: <role-id>
    secret_id_file: /run/vault/secret-id
  #kubernetes: { role: cma-server }
  #token_file: /run/vault/token
```